A freelance journalist works with Claude on background notes for her articles and wants it to look at what is on the web right now, since her stories depend on current events. She goes looking for something she can add to Claude that reaches live pages.

One option in the Claude marketplace is Tavily, listed at claude.com/marketplace/plugins/tavily-connector under the tagline "Connect your AI agents to the web." Tavily is a connector, an add-on that links Claude to an outside service, and its listing states the purpose plainly: it gives Claude real-time web access. To set it up, she opens that listing and uses the "Add to Claude" link, which opens in a new tab.